To get one tidy number for a travel itinerary planner built on Claude, a developer subtracts points from the quality grade for slow or expensive responses. After a prompt rewrite the score falls, and nobody can tell whether the itineraries got worse or merely slower.

Latency, cost and output tokens are side-channel metrics: measurements that an eval takes in addition to quality. Once the app's owner has picked which ones matter, the eval records them on every case. This holds whichever method grades quality, whether a programmatic check, a pairwise comparison, a model-graded rubric or a human spot-check.

The metrics stay in separate columns alongside the quality score and are not folded into it. The planner's results then show quality, seconds, dollars and tokens side by side for each case, so a slowdown appears as a slowdown.